**Q: Is there a `TryPick` method for context edits? I figured Claude's beta context editing would report what it removed as one more content block in C#.**

There isn't one, because that information is not a content block. In the Anthropic C# SDK, context-edit metadata sits on its own field of the beta reply, `BetaMessage.ContextManagement`. The field is nullable, so test it before reading. When present, its `AppliedEdits` collection lists the edits that were applied, and each entry's `ClearedInputTokens` gives the number of input tokens cleared.

```csharp
BetaMessage resp = await client.Beta.Messages.Create(betaParams);

if (resp.ContextManagement is { } ctx)
{
    foreach (var edit in ctx.AppliedEdits)
        Console.WriteLine($"cleared {edit.ClearedInputTokens} tokens");
}
```

The pattern `is { } ctx` skips the loop when the field is null.